Claude Gateway runs its own OIDC, so when it is deployed to Cloud Run with the Terraform example in anthropics/claude-code, the Cloud Run invoker IAM check must be either opened or disabled. The preferred route avoids any `allUsers` binding and keeps working under Domain Restricted Sharing, whose orgs reject `allUsers`. To take that route, the user puts `invoker_iam_disabled = true` in `terraform.tfvars`.